# On-call runbook: someone reports that an agent did the wrong thing

**Scope:** sessions in Claude Managed Agents (beta). Steps 1 and 3 use the Claude Console, whose session viewer is open only to Developers and Admins.

**1. Identify the session and its owner.** Open the Sessions page at `platform.claude.com/sessions`. It lists every session in the workspace, and the **Created by** column tells you who started each one. Use it to confirm that you have the right session, then select that session to open the viewer.

**2. Search for reported errors.** When something goes wrong in a session, it reports the problem as a `session.error` event. Go through the session's events and record any of these in the ticket.

**3. Look at what the tools returned.** Odd agent behavior often traces back to a tool call that failed. In the viewer, the Inspector is the side panel of session details; its **Tools** tab gives call counts, failures and median duration for each tool. Select a tool with failures to see its calls, and jump from a call to its place in the transcript, where the input and result appear.

**4. Make the next run easier to read.** If the agent left little account of its work, add logging instructions to its system prompt so that it summarizes what it did and what it found. One possible wording:

```text
At the end of each task, list the actions you took and summarize your findings.
```

**5. Close the ticket.** Note the session ID, its creator, the errors found, the tools that failed and any prompt change.